**Writing a client factory for several Claude platforms in PHP**

A factory function that builds a Claude client for any supported cloud cannot use one uniform expression, because the Anthropic PHP SDK splits its six platform clients evenly. For Google managed Claude on Google Cloud, Amazon Bedrock `bedrock-runtime` and Microsoft Foundry, the factory calls a static constructor on `Anthropic\Vertex\Client`, `Anthropic\Bedrock\Client` or `Anthropic\Foundry\Client`. For `bedrock-mantle`, Claude Platform on AWS and Anthropic managed Claude on Google Cloud, it writes `new` with named arguments on `Anthropic\Bedrock\MantleClient`, `Anthropic\Aws\Client` (beta) or `Anthropic\GoogleCloud\Client` (beta).